An early, plain no, a reason stated a single time with no second apology for the policy, and an ending on the customer's next practical step make up the shape of a refund refusal that still aims to keep the customer. In one invented case that next step is sending a video of a grinding stand mixer to start a warranty claim. These three qualities are how Anthropic's Small Business plugin describes the draft in its ticket-deflector skill's example `deny-refund-request.md`.